**Q: New to the Compliance API. Where can I see the history of who touched what on our Security posture page?**

Use the Activity Feed. For the Security posture page in claude.ai Organization settings, it tells you what changed, when, and who made the change. Its records are called activities, or events. One is written whenever someone attests to a control (records how the organization stands on it), changes an attestation, or clears one.

Automatic endings are less dependable: when an attestation ends on its own, the feed records an activity only sometimes. If you rebuild state purely from the feed, an attestation can look active after it has ended, so compare your stored events with current results from the Security posture results endpoint.